**`/add-dir`, `--add-dir` and `permissions.additionalDirectories` for blocked writes**

`/add-dir <directory>` at the Claude Code prompt, or `--add-dir <directory>` at startup, lets Claude write to an existing directory that `permissions.blockWritesOutsideWorkingDirectories` was blocking. Listing the directory under `permissions.additionalDirectories` in user or managed settings keeps it writable in every session. A Claude Code settings file such as `~/.claude/settings.json` is an exception: after its directory is added, Claude Code refuses the write because the target is a settings file. Edit that file yourself.